Output from the Claude bash tool, which lets Claude request shell commands, gets no automatic trimming from the Claude API. If a large file or a verbose command makes the request oversized, the API rejects the request. The application therefore cuts long output before returning it in a `tool_result` block. This Python function keeps the first 100 lines by default and reports the total:

```python
def truncate_output(output, max_lines=100):
    lines = output.split("\n")
    if len(lines) > max_lines:
        truncated = "\n".join(lines[:max_lines])
        return f"{truncated}\n\n... Output truncated ({len(lines)} total lines) ..."
    return output
```